**I keep mixing up the two Compliance API read scopes. For preferences, roles and groups, which goes where?**

The split on a Compliance Access Key is:

| Call | Scope |
| --- | --- |
| User preferences (beta, Claude Enterprise only) | `read:compliance_user_data` |
| List group members | `read:compliance_user_data` |
| List roles, get a role | `read:compliance_org_data` |
| List groups, get a group | `read:compliance_org_data` |

Calls that return data about individual people take the user scope, and role and group definitions take the org scope. Requesting user preferences without `read:compliance_user_data` gets you 403 Forbidden. Groups straddle the line: listing them needs one scope and reading their members needs the other, so create the key with both if you plan to walk from groups down to people.